A client household cannot be resolved in BlackRock Advisor Center, although a saved portfolio can be looked up there by name. The word "household" in Advisor Center means a grouping of saved portfolios, which differs from the household in the firm's CRM. Custodian-synced accounts are missing from the listings, and what is readable over MCP (Model Context Protocol) is the saved library of portfolios and households. This account of the platform is given in the portfolio-rebalance-review skill of Anthropic's Claude for Financial Advisors plugin, under model-portfolio mapping.